Footnotes for an internal model review at a restaurant point-of-sale company need a denominator. The developer writing them finds 482 problems in one note about Anthropic's SWE-bench Pro subset and 478 in another.

Both are correct. The subset holds 482 problems, but the Claude Opus 5.5 and Claude Sonnet 5.5 runs of September 2026 used a benchmark version whose grading containers can reach only internal package mirrors. That version drops one problem whose test needs a live website, and the reference solution fails there on three others. The remaining 478 are the basis for the Claude Opus 5.5 and Claude Sonnet 5.5 figures.

The Claude Fable 5.1 and Claude Sonnet 5 figures placed beside them are counted over the same 478 problems, although those runs date from August 2026. The footnote for these comparisons should therefore say 478.